A Bundle Domain is one entry returned by List Bundle Domains, the beta Claude API endpoint that lists the hosts a Claude Tag Bundle allows or blocks. In the example response, the object has eight fields: `id`, `action`, `bundle_id`, `created_at`, `match`, `read_only`, `type` and `updated_at`. The example `id` is `apr_01SvpyRQK3nN6eH9uhRA7n1q`, and `type` has the value `"bundle_domain"`.